**Decision guide: where will the Zoom experience run?**

A developer who asks Claude for help with a Zoom app may mean several different things. The Query Routing Playbook of the Zoom plugin, a partner-built Claude plugin in Anthropic's knowledge-work-plugins repository, separates these cases by skill.

*Does the app run inside the Zoom client?* Then the query belongs to `zoom-apps-sdk`, which covers the in-client app model and APIs.

*Should full Zoom meetings or webinars be embedded?* The route is `zoom-meeting-sdk`, the skill for meeting runtime integration.

*Is the aim a custom video session experience?* That goes to `zoom-video-sdk`, the custom media UX runtime.

*Is it unclear which of the last two is wanted?* With low confidence, Claude asks one focused question before final routing. The playbook's wording for this case is: "Do you need embedded Zoom meetings, or a fully custom video session UI?"

*Does the request combine several needs?* Several skills are then chained, under the rule that the chain stays minimal and gains no extra skill without explicit need. The playbook's own example is a Linux bot that joins meetings, auto-creates meetings, streams the transcript and tracks lifecycle events. Its recommended chain runs `zoom-general`, `zoom-oauth`, `zoom-rest-api`, `zoom-meeting-sdk`, `zoom-rtms`, `zoom-webhooks`. The playbook gives a reason for each of the last four: meeting provisioning, runtime join/control, the live transcript/media stream and lifecycle notifications, respectively.